**Q: I'm building a per-user admin view on the Zoom Contact Center API. What's available for a user's queues and recordings?**

Four operations apply, according to the endpoint inventory in the Zoom plugin of Anthropic's knowledge-work-plugins repository. Operation IDs are in parentheses.

```
GET    /contact_center/users/{userId}/queues             (listUserQueues)
PATCH  /contact_center/users/{userId}/opt_in_out_queues  (BatchOptInOrOutUserQueues)
GET    /contact_center/users/{userId}/recordings         (listUserRecordings)
DELETE /contact_center/users/{userId}/recordings         (deleteUserRecordings)
```

The first lists the user's queues, and the PATCH request batch opts that user in or out of queues on its own `opt_in_out_queues` path. Recordings share a single path, where GET lists the user's recordings and DELETE deletes them.